One structured outputs call is not limited to one label. The feature makes Claude's response match a JSON schema sent with the request, and that schema can hold several fields. Claude Platform's feedback classification example, which runs on `claude-opus-5-6`, asks for four attributes together: a category, a confidence score, tags and a sentiment. All four come back in the same JSON response, laid out as the schema specifies.